**Code review: a Python script that compares Claude models by cost**

The script scores an eval, a fixed set of cases run on every model. Each result holds the `usage` block from a Messages API response and a flag recording whether the model completed the task.

```python
def cost_figure(results, input_rate, output_rate):
    total = 0
    for r in results:
        u = r["usage"]
        total += u["input_tokens"] * input_rate / 1_000_000
        total += u["output_tokens"] * output_rate / 1_000_000
    return total / len(results)
```

**The loop is right.** A Claude API call costs its input tokens times the model's input rate plus its output tokens times its output rate, and the counts are read from `usage`. Summed over every call, `total` is the run cost.

**The divisor is wrong.** `len(results)` counts calls, so the function returns cost per call. Models should be compared on cost per completed task, meaning the run cost divided by the number of tasks the model got right. A call that returns a wrong answer is still billed, and that spending has to be carried by the tasks the same model does complete. Dividing by calls hides it and flatters a model that makes mistakes.

```python
    completed = sum(1 for r in results if r["completed"])
    return total / completed
```

Leave the loop running over all results, since filtering out failed calls would drop billed spending from the run cost.

**Check the rates the caller passes in.** The Batch API runs the same models at half the price on input and output tokens. One comparison must use a single basis: batch rates for every model, or standard rates for every model, never a mixture.